**Stopping automatic approval of a repository's MCP servers**

MCP servers committed in a repository's `.mcp.json` are approved automatically in Claude Code cloud sessions outside a project thread, with no more than one repository's file loading when a session has several. Operators of self-hosted environments, in public beta on Team and Enterprise plans, can make sessions skip those servers unless approval comes from settings outside the repository's commits, for example `enabledMcpjsonServers` in `~/.claude/settings.json` on the host. With Claude Code v2.1.319 or later, the runner flag for that is `--trust-workspace false`.